`/review-fi-portfolio` in the LSEG Financial Analytics Plugin (Anthropic's anthropics/financial-services repository) requires one input: the bond identifiers, supplied as comma-separated ISINs, CUSIPs or RICs. Three further inputs are optional. Position sizes or weights can be given, and equal weight is assumed when they are not. A specific scenario such as "+100bp" (basis points) can be named, with the standard grid as the default. A valuation date can be set, and it defaults to today.